In a large monorepo, Hana placed a `CLAUDE.md` instruction file inside the `billing` subfolder. She started Claude Code, ran `/context` to see what was in the context window, and found no sign of the file. Her workaround was going to be pasting its contents into the top-level file.

That isn't necessary on this evidence. Claude Code loads subdirectory `CLAUDE.md` files on demand, not at session start, and for that reason they don't appear in the `/context` breakdown. The absence of Hana's subfolder file from the list is expected behavior.

For other memory files that are missing from the breakdown, the thing to check is the file's location against the way Claude Code loads `CLAUDE.md` files.